Kenji writes long task descriptions with a separate line for each acceptance criterion. He used to squeeze them into one line, because pressing `Shift+Enter` at the bottom of the `claude agents` screen launched the task and dropped him into the conversation.

That screen is agent view, the research-preview feature of Claude Code for managing background sessions, and the field at the bottom is its dispatch input. Claude Code v2.1.248 changed the keys there. `Shift+Enter` became a newline, matching the main prompt, where previously it dispatched and attached (attaching means entering the session's full conversation). `Ctrl+Enter` took over dispatching and attaching immediately, but only in terminals where the `?` overlay lists `ctrl+enter to start and open`.

Kenji can check that overlay to see whether his terminal offers the shortcut. Agent view's keyboard shortcuts may change while it is in preview.